**When the corporate login can't be used directly**

Everyone at Ravi's accounting firm signs in with Microsoft Entra ID, and he wants the same login for a ledger MCP server used from Claude for Excel on Amazon Bedrock. Entra ID doesn't offer dynamic client registration, which connector sign-in requires.

For an identity provider that doesn't meet the OAuth sign-in requirements of the Claude for M365 add-ins on third-party platforms, Ravi runs his own authorization server that does meet them. It can be on the MCP server's origin or on a separate origin. If the MCP server publishes protected-resource metadata, that metadata must name this authorization server.

Sign-in then goes this way:

1. The add-in opens his server's authorization endpoint in the user's browser.
2. That endpoint can redirect the user to the identity provider.
3. His authorization server sends the browser to `https://pivot.claude.ai/auth/gateway-callback` and issues the tokens.